A timeline view that assumes strict alternation, with a model request finishing before a call starts and the call finishing before the next request, does not fit Claude Managed Agents sessions with async tools (beta header `managed-agents-2026-04-01`). Time spent on a call can coincide with time spent on model requests. In the OpenTelemetry hierarchy, that call sits one level beneath the turn span, meaning the span for the period of `running` in which the call runs. Both the overlap and the parent relationship describe the span of a call that the API runs.